Deciding as a team what an AI agent can access and what tools it may use becomes possible when the agent operates as itself instead of as an extension of one member. An agent with this separate identity is called a multiplayer agent in Building Effective Human-Agent Teams, a Claude Academy course on how humans and agents work together on shared goals.